A community forum for amateur astronomers runs on PHP, and its admin wants Claude Opus 4.6 on Amazon Bedrock to suggest thread titles. He hasn't decided between the most available routing and US-only routing, and fears he'll have to write the integration twice.

One integration serves both. Anthropic's PHP SDK creates a `bedrock-runtime` client with `Bedrock\Client::fromEnvironment()`, and the `model` argument picks the routing:

```php
<?php

use Anthropic\Bedrock;

$client = Bedrock\Client::fromEnvironment();

$message = $client->messages->create(
    maxTokens: 256,
    messages: [
        ['role' => 'user', 'content' => 'Title a thread about spotting Saturn']
    ],
    model: 'global.anthropic.claude-opus-4-6-v1',
);
```

That ID uses the global endpoint, which routes to regions with capacity. Changing it to `'us.anthropic.claude-opus-4-6-v1'` uses the US regional endpoint, which needs a covered AWS region such as `us-west-2` and costs 10 percent more outside AWS GovCloud. Pin the SDK before API version `2026-10-21`, because Bedrock can return a 400 error for models numbered 4.6 or lower.